**Claude Messages API, got a 429. How do I tell whether sudden traffic growth caused it?**

Check the field `error.details.error_code` in the response. When a ramp limit triggers the 429 `rate_limit_error` on the Messages API, that field holds the value `ramp_limit_exceeded`. A ramp limit is the Claude API's cap on how fast your organization's token usage on a model can grow, and it is separate from your rate limits. That separation is why the field is useful: after a sharp jump in traffic, the error can appear even when you are under your rate limits, and `ramp_limit_exceeded` identifies the ramp limit as the cause.